Some statements in study material are probably right yet still need a second look in an outline, a casebook, a prep course or the primary source before a student depends on them. Anthropic's claude-for-legal law-student plugin has a bracketed tag for exactly this case. Students see it often in output from the irac-practice, legal-writing, flashcards, case-brief and bar-prep-questions skills, where it is applied liberally. The tag reads `[VERIFY: claim — check source]`.